**Q: I've noticed that not every Bigdata.com tool in Claude starts with bigdata_. Is that right? And which ones handle search and screening?**

That's correct. In Bigdata.com's Claude marketplace listing, the three entity and security tools carry no bigdata_ prefix: find_entities, find_securities and get_securities. The search, screening and calendar tools do use the prefix. They are bigdata_search for search, bigdata_screen_companies for screening, and bigdata_events_calendar for the calendar. The events tool is named for events in general, even though the listing's description mentions checking the earnings calendar. Together these six names cover searching, screening companies, the calendar, and finding entities and securities through Bigdata.com.